**Decision guide: a Claude model that requires data retention**

Certain Claude models require 30-day data retention. An organization with a legacy zero data retention arrangement (Legacy ZDR) finds out that a model falls outside its arrangement when the Claude API answers with a 400 `invalid_request_error`:

```text
In order to access this model, your organization or workspace must have data retention enabled.
```

**Is the response a 404?** Claude Mythos models report this condition as a 404 `not_found_error`. That status is ambiguous, since it can equally mean that you have no access to the model. Ask your account team to confirm access first, and turn on retention only afterward.

**Can you accept retention?** If so, make the call from a workspace that has 30-day retention enabled. Consider the scope before changing anything: the setting applies to that workspace's requests to every model, including models that don't require retention.

**Do you want to keep zero data retention?** Three routes exist, and two of them are conditional.

| Route | Condition |
|---|---|
| Use Enterprise Frontier Safeguards | Your organization qualifies for it |
| Become eligible under Legacy ZDR | For Claude Opus 5.6; check whether your organization can |
| Switch to a model with no retention requirement | Claude Opus 5.5 is one such model |

The choice therefore comes down to whether the specific model or the zero retention arrangement matters more, unless one of the two conditional routes lets you keep both.